Listing or creating groups goes through `/scim2/Groups`, and acting on a single group goes through `/scim2/Groups/{groupId}`. Users follow the same pattern: `/scim2/Users` for listing and creating, `/scim2/Users/{userId}` for one user. No other paths appear in the Zoom Plugin's inventory in Anthropic's knowledge-work-plugins repository, where these four are the complete set of path templates for the Zoom SCIM2 API.